# Design note: an event handler for Claude Messages API streams

Our client reads streamed text replies from the Claude Messages API over raw HTTP. The API sends Server-Sent Events (SSE), each made of an `event:` line with a name and a `data:` line with JSON. Since the JSON's `type` equals the event name, the handler dispatches on `type`.

The handler has one case per event, listed in the order a text reply produces them:

1. `message_start`: save the `id` (shaped like `msg_...`) from the `message` object.
2. `content_block_start`: create a text buffer keyed by `index`. The event's `content_block` is, for example, `{"type":"text","text":""}`, so the buffer starts empty.
3. `content_block_delta`: append `delta.text` from the `text_delta` to the buffer with the matching `index`.
4. `content_block_stop`: mark the buffer at that `index` as closed.
5. `message_delta`: record `delta.stop_reason` and `usage.output_tokens`.
6. `message_stop`: finish, because the stream is over.

These payloads serve as test input for cases 3 through 6:

```
data: {"type":"content_block_delta","index":0,"delta":{"type":"text_delta","text":"Hello"}}
data: {"type":"content_block_stop","index":0}
data: {"type":"message_delta","delta":{"stop_reason":"end_turn"},"usage":{"output_tokens":12}}
data: {"type":"message_stop"}
```

After processing them, block `0` should contain "Hello", the stop reason should be `end_turn`, and the output token count should be 12.

The order shapes one design choice. Closing a block does not end the message, so the handler keeps reading after `content_block_stop`. The `message_stop` payload shown has only a `type`, which means the stop reason and token count are taken from the preceding `message_delta`.